**Tabletop exercise: cutting Anthropic's access on Claude Enterprise**

*Setting.* A company uses Claude Enterprise with customer-managed encryption keys (CMEK), the arrangement in which Anthropic encrypts certain data at rest with a key that the customer holds. The organization's Primary Owner performed the setup; a user with the Owner role could also have done it. The key sits in Azure Key Vault, one of three services that Claude Enterprise accepts, alongside AWS KMS and Google Cloud KMS.

*Prompt 1. The facilitator asks what the company can do with the key.* The expected answer names three powers that come from keeping control of it: rotating the key, auditing how it is used, and removing Anthropic's access.

*Prompt 2. The cloud team disables the key at 09:00. A participant says that access ended at 09:00.* The group should correct this. The loss of access comes within about an hour of disabling, so by roughly 10:00 Anthropic can no longer decrypt the data that the key protects.

*Prompt 3. A participant reports that all of the company's stored data is now unreadable to Anthropic.* That claim goes too far. The customer's key covers certain data, while other data can remain under Anthropic's key. The product decides where the line falls, so the report should be limited to what CMEK covers on Claude Enterprise.

*Prompt 4. Someone proposes deleting the key "to be thorough."* The facilitator stops the exercise and asks who accepts the outcome. After a deletion, Anthropic has no way to recover the data that the key protected.

*Debrief.* Each participant writes one sentence on disabling and one on deleting, and the group compares them.